**Q: Is there a ceiling on how many subagents Claude Code runs simultaneously? Two machines on our team seem to behave differently.**

Yes, Claude Code limits how many subagents Claude can run at once within a session. From v2.1.349 the default depends on the machine's memory, which may account for the difference you see:

- More than 4 GB of memory: 64 subagents
- 4 GB or less: 32 subagents

To pick your own number, set the `CLAUDE_CODE_MAX_CONCURRENT_SUBAGENTS` environment variable to a positive whole number. Some runs are treated differently: `/subtask` forks and resumed subagents count but aren't blocked, Ultracode sessions are exempt, and workflow agents and agent team teammates don't count.